**My agent's instructions are really long. Where do they go, and how much text can I send?**

They go in `system`, a body parameter of the Claude API's Create Agent endpoint for Managed Agents (`POST /v1/agents`). Its value becomes the agent's system prompt, and the ceiling is 400,000 bytes of UTF-8 text. The limit counts bytes and not characters, so measure the encoded size of the prompt when you get near it. You can also leave `system` out or send null, because the field is optional.

```json
{
  "model": "claude-opus-5-5",
  "system": "You review pull requests and summarize the risks."
}
```

That snippet shows only part of a request body. Create Agent is a beta endpoint, and it needs the `anthropic-beta: managed-agents-2026-04-01` header.